Warnings about security issues during editing are the key feature of one official Claude Code plugin, security-guidance, whose stated purpose is security awareness. "Security-sensitive code" is the codebase signal tied to it in the quick reference of the claude-automation-recommender skill, a skill in the claude-code-setup plugin of the anthropics/claude-plugins-official repository.